Every request from a fleet-maintenance platform's research agent fails with a 400 error. The agent runs on Claude Fable 5.2 (`claude-fable-5-2`), and its requests insist that Claude call some function before answering:

```json
{
  "tool_choice": { "type": "any" }
}
```

That value is a forced tool call, and Claude Fable 5.2 doesn't accept one. In the Claude Messages API, the `tool_choice` types `any` (call one of the provided tools) and `tool` (call the named tool) both return a 400 error on Claude Fable 5.2 and 5.1, Claude Mythos 5.2 and 5.1, Claude Opus 5.6 and 5.5, and Claude Sonnet 5.6 and 5.5.

On these models, leave `tool_choice` at its default, `auto`, and state in the prompt when the tool applies, for example "Look up the service history before recommending a repair." Claude might still skip the tool, so check the response for a `tool_use` block.